Checking an organization's connector request blocks can mean reading a single block or listing the blocks. A single block comes from GET /v1/organizations/connector_request_blocks/{directory_connector_id} as a `BetaConnectorRequestBlock`, so the directory connector ID is needed. The listing comes from GET /v1/organizations/connector_request_blocks as a `BetaConnectorRequestBlocksPageCursor`, with no ID in the path. Anthropic's TypeScript SDK exposes them as the beta methods `retrieve` and `list` of `client.beta.organization.connectorRequestBlocks`.

```ts
client.beta.organization.connectorRequestBlocks.retrieve(directoryConnectorID, { ...params })
// -> BetaConnectorRequestBlock
client.beta.organization.connectorRequestBlocks.list({ ...params })
// -> BetaConnectorRequestBlocksPageCursor
```